Yusuf published the company's shared server connections from a central configuration service. Staff on fully managed laptops got them straight away. On contractors' laptops the connections did not take effect until each person approved them.

The service is a bootstrap server, which returns configuration to Claude Desktop on 3P (third-party), and the key is `sshConfigs`, the list of SSH connections offered in the environment menu of Code, the app's coding surface. That key is marked "Consent required". A value that a bootstrap server delivers applies only after the user approves it, unless machine-scoped device management set that server's address, as it had on the staff laptops. The `trustBootstrapDelivery` key overrides that default.

Yusuf can also choose another channel: a value set in an MDM (device management) profile, the local configuration file or the Enterprise Admin Console needs no approval.